It is the last working day of the month, and a financial controller at a furniture wholesaler cannot tell what is stopping her from finishing the books. Checking would normally mean jumping among several screens. The Payhawk plugin for Claude is meant to help finance teams close the month without that hopping. Through Claude, the team can find close blockers, uncoded or unexported items, failed exports and missing documents. The plugin also lets them review and recode expenses. The controller can therefore ask Claude which items are uncoded, which exports failed and which documents are missing, then recode the expenses that need it. Changes are limited to what she could already do in the Payhawk app.